**Q: I'm a bench scientist, not a programmer. Is the Instrument Data to Allotrope skill for Claude meant for someone like me, or is it really an IT tool?**

You're one of its intended users. The skill was designed for three groups who work with laboratory instruments: lab scientists, data managers and informatics teams. What they have in common is a need to take disparate instrument outputs and standardize them into a consistent format, and the skill lets them do so without writing code from scratch. In practice, it converts raw files such as CSV, Excel or TXT exports into Allotrope Simple Model (ASM) JSON or flattened 2D CSVs.